**Q: With the `study-plan` skill in Anthropic's claude-for-legal Law Student plugin, my understanding is that I rarely need a flag: the first run builds, later runs update. Correct?**

That's right. Of the skill's four flags (`--build`, `--update`, `--status`, `--cram`), two act as defaults. When no plan exists, `--build` is the default: it gathers inputs (exam, subjects, hours per week, days off, methods), builds the phase structure and a daily schedule for the first two weeks, and writes `study-plan.yaml`. Once a plan exists, `--update` is the default: it re-reads `session_history`, adjusts subject priorities and `weekly_hours`, and fills in the next stretch of the daily schedule. You can still be explicit:

```
/law-student:study-plan --build
/law-student:study-plan --update
```